AnythingMCP, a plugin in the Claude marketplace that turns business APIs into tools Claude can use, exposes eight tools to Claude. Its listing names them as follows:

```
anythingmcp_describe_tool
anythingmcp_get_configuration_url
anythingmcp_get_workspace_guide
anythingmcp_list_connectors
anythingmcp_run_read_tool
anythingmcp_run_write_tool
anythingmcp_search_tools
kg_how_to_obtain
```

Seven of the eight names begin with the prefix `anythingmcp_`, and `kg_how_to_obtain` is the one that does not.